Connecting a Claude Code plugin to a database, an API, an external service or a tool through a Model Context Protocol (MCP) server raises several questions. One is whether to configure the server in `.mcp.json` or `plugin.json`, and another is whether to authenticate with OAuth, tokens or env vars. Authors also deal with naming and using MCP tools in commands and agents, expanding `${CLAUDE_PLUGIN_ROOT}` and user variables, integration patterns and performance optimization. Anthropic's plugin-dev toolkit treats these topics in its mcp-integration skill.